More than 700 actions, spread across contacts, conversations, calendars, deals, workflows, invoices, social posts, AI agents and other areas, make up the full set of MakeBox tools for GoHighLevel. That figure comes from a Claude marketplace listing, which states that the whole set, and not just the email campaign part, comes with the plugin called Email Marketing for GoHighLevel.